**Q: No flow directory exists yet for my Claude eval, since we're still reviewing inputs. Where does the review page go, and may I call it `report.html` for now?**

Create the flow directory and put the page there. When the inputs review comes first, making that directory is part of the job.

Choose another name, though. `report.html` belongs to the report builder's output, and a custom eval or hillclimb page never takes it. The page is one self-contained `.html` file with its own name, and the script that builds it sits beside it. For example:

```
.claude/hillclimb/<flow>/
  inputs-review.html
  build-inputs-review.mjs
```

Those two file names are only illustrations, and any name other than `report.html` works.